Luis is responsible for a drone's weight budget. Thirty versions of a battery tray are about to be generated, and he dreads opening each one to copy its weight and outer dimensions into a spreadsheet.

He does not have to. The design-space-explore skill in the Claude for Manufacturing plugin, which generates CAD variants of an existing Autodesk Fusion model, captures properties for each variant: parameter values, mass, volume, bounding box, and every other property the model computed. It puts them in a manifest with one row per variant, in the shape that the `trade-study-report` skill consumes, so the batch can be handed off to the trade study. One detail matters for a weight budget: a property the model could not compute is recorded as absent, not zero, so a tray without a mass reading counts as unmeasured.